**Can I base access control on the `source` fields in Inference hooks?**

*Anthropic signs the request, so I've been treating `source.application` and `source.client` as verified facts about where the user is working.*

Those two values aren't verified. In Inference hooks, available only to Claude Enterprise organizations, `source.application` names the Claude product and `source.client` names the kind of app, such as `"desktop"` or `"cli"`. Either one can depend on what the app says about itself, and Anthropic doesn't check that report.

Use them as advisory routing metadata in your AI security server, the service that returns allow or deny verdicts. They don't form a trust boundary, so a security-critical policy decision shouldn't depend on them alone.